"I do not have a current balance. This run needs USD 10,652 in the account by the 20th." That is the sample wording Anthropic's payroll-prep skill gives for a payroll run with no cash data behind it. When the data exists, the wording is fuller: the skill's example gives a balance of USD 31,400, the amount and date of the run, a queued Ferguson payment run, and the amount remaining. Both versions are the cash line of the run sheet in the Small Business plugin.